**Skills and agents compared in a Cowork plugin**

Anthropic's create-cowork-plugin skill, in the knowledge-work-plugins repository, instructs Claude to treat skills and agents differently when it builds a plugin for Claude Cowork.

| | Skills | Agents |
|---|---|---|
| Purpose | Specialized knowledge that Claude loads on demand, or user-initiated actions | Autonomous multi-step tasks; marked uncommon |
| Trigger question | Which user queries should trigger it? | Proactively, or only when requested? |
| Other design questions | Knowledge domains covered; reference files; for a user-initiated action, arguments and tools (Read, Write, Bash, Grep, etc.) | Tools needed; output format |
| Description | Third-person, in the frontmatter, with specific trigger phrases | Includes `<example>` blocks showing triggering conditions |
| Body | Directives for Claude | A system prompt in the markdown body |

Skills are to use progressive disclosure, which means a lean `SKILL.md` body of under 3,000 words with the detailed content placed in `references/`. The body tells Claude what to do and is not a message to the user.

Two other component types cover needs outside this comparison. MCP servers handle external service integration, such as databases, APIs and SaaS tools. Their config goes in `.mcp.json` at the plugin root, and the README documents the required environment variables. Hooks, marked as rare, are for things that should happen automatically on certain events, such as enforcing policies, loading context or validating operations. Their config goes in `hooks/hooks.json`, and the skill prefers prompt-based hooks for complex logic.